`shared/evals/report/build-report-lite.mjs`, the claude-api skill's lite builder for an eval's `report.html`, is a 15 KB file with no dependencies. Copying it into the committed eval directory makes an eval from `/claude-api build-eval` fully self-contained. Without that copy the builder stays with the skill, and a teammate obtains it by running a `/claude-api` command that extracts it.